`GET /inclusion` and `GET /consistency` are the two proof endpoints of the Access Transparency transparency log (beta), and both are conveniences. Checkpoints, tiles and entry bundles match the wire format of C2SP tlog-tiles exactly; that open specification serves a log as signed checkpoints plus tiles of hashes and entries. Any proof can be computed from those tiles. A client therefore need not trust what a proof endpoint returns, and it checks the returned hashes against a signed checkpoint.